**Is there a Code w/ Claude 2026 talk about using Claude Code for the whole business, and not only for writing software? What does it cover?**

Yes. The Code w/ Claude 2026 session titled "Running every layer of two businesses with Claude Code" is about using Claude Code across every function of two businesses. The work it covers runs from the commercial side to the technical side: scoping, proposals, agentic products, security scans, newsletters, market research, and pushing code to production. Someone looking for an example of Claude Code handling tasks such as proposals and newsletters alongside shipping code would find those areas named in the session's description.